**Managed proxy variables on computers with a system proxy**

A desktop-support lead put proxy variables into Claude Code's managed settings for a third-party (3P) deployment of Claude Desktop. Many of the office machines also have a system proxy configured, and he needs to know whether his variables take effect on them.

Claude Desktop v1.44121.1 (2026-09-02) settled this for 3P deployments. `HTTPS_PROXY`, `HTTP_PROXY`, and `NO_PROXY` set in the `env` block of Claude Code's managed settings were changed to apply to Chat, Cowork, and Code sessions even when the computer has a system proxy configured.

Managed settings here means either `managed-settings.json` or the organization's server-managed Claude Code settings. He keeps the three variables in the `env` block of whichever one the company uses and does not need to remove the system proxy for them to apply.